**Q: My lookup from service account ID to name fails for one `svac_...` entry in our Claude usage data. Nobody here made it. Should I fix the lookup?**

Yes, let it handle IDs that aren't in your list. Usage from some Claude Managed Agents sessions is reported under a service account that Anthropic manages, with an ID of the form `svac_...`. The usage report of the legacy Usage and Cost API (`/v1/organizations/usage_report/messages`) can therefore show a service account that your organization never created. That Anthropic-managed account isn't listed with the service accounts you create yourself, which is why the lookup finds nothing. This applies to some Managed Agents sessions, not necessarily all of them.